**Glossary of interface labels for adding an AWS KMS key to Claude**

The labels below appear when you set up customer-managed encryption keys (CMEK) with AWS KMS on Claude Platform or Claude Enterprise.

**Encryption keys.** The area where a key is added. For Claude Platform it is part of the Data retention page in the Claude Console (https://platform.claude.com/data-controls/retention#encryption-keys). For Claude Enterprise it is on **Data and privacy**, under **Organization settings** in claude.ai (https://claude.ai/admin-settings/data-privacy-controls).

**Dropdown menu at the top of Data retention (Claude Platform).** Pick **Organization** here when **Encryption keys** isn't showing. Pick a workspace when you are ready to attach a key to it.

**Encryption key (Claude Platform).** The singular label is the workspace setting where you select a key to attach. Attaching can't be undone.

**Add key.** The button that opens the dialog on either product. The first screen asks for a **Display name** and a provider, which is **AWS KMS** in this setup. **Continue** leads to the second screen.

**KMS key ARN.** The field on that second screen where you paste the key's ARN before clicking **Add**. On Claude Enterprise, adding the key is irreversible.

**Verify (Claude Platform).** A control beside each key in the list. Clicking it runs the check.

**Connected / Connection failed.** The passing and failing results of **Verify**.

**Encryption key configured.** The success message on Claude Enterprise, where the check follows **Add** and can last up to 30 seconds. Click **Done** to finish.

**The encryption key couldn't be added.** The failure message for the same Claude Enterprise check. Find the cause, then retry.